**Do I have to rotate our Claude Tag API key every time someone leaves the team? I assumed it was tied to the account of whoever generated it and would simply die with that account.**

It won't die with the account. The Claude Tag API, a beta for Claude Enterprise organizations, uses an Enterprise Admin API key, and that key is owned by the organization. When its creator departs, the key keeps working.

Offboarding a person therefore doesn't cut off access through a key that they made, which is a reason to guard it carefully. Don't share the key with others, and never check it into source control. The sample code reads it from the `ANTHROPIC_API_KEY` environment variable, so the value stays out of the script itself.